A nurse has accepted a job in another city and has a few weeks to find somewhere to live. She already plans the move in conversations with Claude and wonders whether the housing search can happen there too.

The Claude marketplace has a listing for this, called idealista, at claude.com/marketplace/plugins/idealista. It connects the idealista property service with Claude, and its stated purpose is "Find properties to buy or rent". Both kinds of search are covered, so she could look for a rental now and for a home to purchase later. To set it up, she opens the listing page and selects "Add to Claude", which opens in a new tab. With idealista connected, she can ask Claude for properties by voice or text.